**Which ID comes first when rotating a repository token?**

Rotating the token of a mounted GitHub repository involves two identifiers, and their placement matters. The resource ID, which names the repository on the session, is passed positionally, while the session's own ID travels as the keyword `session_id`. The session keeps going with the new credential instead of being recreated. In the Python SDK for Claude Managed Agents (beta), the method is `client.beta.sessions.resources.update`:

```python
repo_resource_id = client.beta.sessions.resources.list(session.id).data[0].id

client.beta.sessions.resources.update(
    repo_resource_id,
    session_id=session.id,
    authorization_token="ghp_your_new_github_token",
)
```